**Choosing between header and body substitution for a vault secret**

The placeholder that stands in for a vault secret can appear in two parts of an agent's outbound request: a header value or the request body. Each part has its own boolean, `header` for the first and `body` for the second, so you can state where the secret may replace the placeholder. The setting is optional and applies to `environment_variable` credentials created through the beta Claude API endpoint `POST /v1/vaults/{vault_id}/credentials`. Both booleans go in the `injection_location` object.